**Native Commitments and Guaranteed Commitments at Archera: A Comparison**

Archera is a platform for planning, buying and managing commitments on AWS, Azure and Google Cloud, and it offers a connector for Claude. It manages native commitments (Reserved Instances, Savings Plans and Committed Use Discounts) and offers its own Guaranteed Commitments, which are standard cloud commitments with Archera's backing. The table reflects Archera's description of the two.

| Question | Native commitment | Guaranteed Commitment |
|---|---|---|
| How long is the term? | A 1- or 3-year lock-in | As short as 30 days |
| What does Archera charge? | Nothing, because native commitment management is free forever | A premium |
| When does the charge apply? | It does not apply | Only on those the customer chooses to buy, and only while they save the customer money |

Archera presents the guaranteed version as the thing that sets it apart, since the customer gets committed-rate savings on the shorter term. The backing matters when usage changes. In that case, Archera says, one of two things happens: it pays a rebate for what the customer doesn't use, or it lets the customer out of the commitment entirely.

Besides native commitment management, Archera lists visibility, forecasting, planning and automation as free forever.

A user who is weighing a purchase can do the research from Claude. The Archera connector searches the live resource inventory and the catalog of purchasable SKUs, and it compares commitment offers for a given SKU and quantity.